An e-commerce lead has inherited several hundred product pages of uneven quality and wants to know which ones are weak. The catalog-listings skill of the merchant agent, in Anthropic's anthropics/commerce-agents repository, sets out how Claude runs such a catalog audit. It starts from `search_listings` with an empty query and the quality filter, then calls `get_listing` on the candidates to read their full records.

Every listing is measured on the same four things:

1. Missing attributes.
2. Descriptions too thin to search on.
3. A category that the record contradicts.
4. No image where the product type usually has one.

Because the skill fixes these measures for all listings, a rug and a kettle in her catalog are checked against the same list.